The synthesize-research skill, from the product-management plugin in Anthropic's anthropics/knowledge-work-plugins repository, organizes its work as a workflow of five numbered steps. Step 1 is to gather research inputs, step 2 is to process the research, step 3 is to identify themes and patterns, step 4 is to generate the synthesis, and step 5 is to review and extend the result.